Agentic Investing is the name that the Scalable Capital plugin listing, in the Claude marketplace on claude.com, gives to the link between a user's Scalable account and Claude. The listing states: "Agentic Investing connects your Scalable account to Claude once you have authorised it." After that authorisation, it says, Claude can view account information and place orders. The user confirms each order in chat and approves it in the Scalable App.